Someone disables a customer-managed encryption key at 09:00, and each Claude Platform workspace that uses it handles roughly one Messages API request per minute. Organization webhooks (beta) would usually deliver the failure notice by 09:30, possibly while requests are still going through. If the key works again at noon, expect the recovery notice around 12:30. Workspaces with fewer requests see slower delivery. The two notices are `external_key.failed` and `external_key.recovered`, and removing Anthropic's access has the same timing as disabling the key.